Dispatch code for tool use does not have to be written by hand in TypeScript. After each tool's input is described with a JSON Schema or a Zod schema, the Anthropic TypeScript SDK can route the model's inputs to the matching tool and send the tool's result back. The caller supplies `model`, `max_tokens`, `messages` and a `tools` array, awaits the call, and reads the final message through `finalMessage.content`. The method for this Claude Messages API workflow sits in the beta namespace as `client.beta.messages.toolRunner()`.